Before starting, an administrator at a US K-12 school or district should gather proof of their role, for example an employee ID, and confirm that they can use their school or district email. They also need to reach the DNS records of their domain and the identity provider. With these four items in hand, they have what the setup of a Claude for Teachers organization calls for.